Noor's logistics agent sends its requests with the thinking type `between_tools`. She has listed a backup model for policy declines, given it no reasoning settings of its own, and wonders what happens if the backup doesn't support that type.

The beta Claude Messages API resolves this per attempt. With the `server-side-fallback-2026-07-01` beta header, a `fallbacks` entry that leaves out `thinking` uses the request's `thinking` when the fallback model supports that thinking `type`.

```json
{
  "thinking": {"type": "between_tools"},
  "fallbacks": [{"model": "SUBSTITUTE_MODEL"}]
}
```

For this request, a substitute that supports `between_tools` runs with it. One that doesn't support it uses `disabled`, provided the model supports `disabled`. If it supports neither, the attempt uses the thinking `type` that the model uses when a request leaves out `thinking`. Noor can also put a `thinking` object in the entry itself.